Priya is an associate at a private equity firm. Each month a manufacturing company that her fund owns sends its numbers, and she needs to know whether the business is doing what its budget said it would.

The portfolio-monitoring skill addresses this job. It is part of the valuation-reviewer agent plugin in Anthropic's GitHub repository anthropics/financial-services, and its stated purpose is to track and analyze portfolio company performance against plan. It ingests monthly or quarterly financial packages, extracts key performance indicators (KPIs), flags variances to budget and produces summary dashboards.

Priya would supply the company's package along with its budget. The repository states that its agents draft analyst work product for review by a qualified professional and that every output is staged for human sign-off, so Priya remains responsible for verifying the result.